**Q: Latency matters for us. Is there a quicker way to run Claude Opus 5.5, and what does it cost?**

Fast mode is the option to look at. Anthropic says it runs up to 2.5x faster, and it is offered for Claude Opus 5.5 in Claude Code and on the Claude Platform. The price is $8 per million input tokens and $40 per million output tokens, double the standard Opus 5.5 rates of $4 and $20. Two caveats apply. Fast mode was released as a research preview, and 2.5x is an upper bound ("up to"), so a given request may see a smaller gain.